**Q: I'm new to all this and I do back-office work, so API names don't mean much to me. What everyday jobs does the freee plugin for Claude actually mention?**

The official freee plugin includes a skill called `freee-api-skill`, and its description on the claude.com marketplace names specific freee tasks. On the money side, it lists expense reimbursement, transaction registration, quotations, trial balances, journal entries and sales management. For people and time, it lists attendance time-clocking, pay slips, employee management and man-hour registration. The description is cut off on the marketplace page partway through the next item, so these ten are not the whole list. The skill's role is to provide detailed API references and usage guides, and it works with `freee-mcp` and `freee-sign-mcp`.